Same models, believable volume: these are the two things to confirm before a measured Claude API total is labeled as one application's cost. A small ticket-classification service whose code names one model should not be matched with a report listing several models and a far larger token count than its requests could produce. Such a gap appears because reports from the Usage and Cost Analytics API span the entire organization, so other projects' traffic can be included in them.